A genealogy site lets members load transcribed family letters and diaries for Claude Opus 5 to cross-reference. Its upload screen promises room for "about 750,000 words," a figure the developer carried over from an older integration.

That estimate belongs to models that came before the current Claude tokenizer, the component that turns text into tokens. Those earlier models fit about 750k words in 1M tokens. The current tokenizer was introduced with Claude Opus 4.7, and on it 1M tokens is roughly 555k words, or about 2.5M Unicode characters.

For Claude Opus 5's 1M-token context window, the screen should use the 555k-word figure. A 650,000-word collection looks safe under the old rule and exceeds the current estimate. All of these conversions are approximate, so the site should treat them as rough guides.